`remoteControlAtStartup` is the Claude Code settings key that turns on auto-connect for Remote Control, the feature that lets you continue local sessions from a browser or the Claude mobile app. Setting it to `true` is an alternative to changing the option in `/config`. For terminal sessions, the outcome varies with the place you define the key. In user settings, `~/.claude/settings.json`, it looks like this:

```json
{
  "remoteControlAtStartup": true
}
```

There it enables auto-connect unless a higher-precedence settings source sets the key to `false`.